**The certificate option with no CA key in the deployment**

The option called **Your own server certificate** is the only one of three certificate options for a Claude Enterprise MCP tunnel that leaves the certificate authority (CA) key outside the deployment. It comes with work: you create a CA dedicated to the tunnel, then issue the server certificate for the stack's proxy, `mcp-proxy`, and renew it yourself. The other two options, **Your own CA** and **Setup token**, both place the CA key inside the deployment.